**Q: I remember the Skills row in Claude Code's `/context` showing a number far above my configured budget. Is it still unreliable?**

That was the behavior before v2.1.196. In those versions the row counted the full text of every skill description, so it could display a value several times larger than the configured budget.

From v2.1.196 on, the Skills row reports the size of the skill listing after the budget has been applied. The listing is the set of skill names and descriptions that Claude Code loads into context, and the budget is its character limit. The figure in `/context` therefore matches what the model receives.